**`/hooks` says only managed hooks run in Claude Code**

Your own hooks may be missing from Claude Code's `/hooks` menu because of an organization policy. The sign is this line in the menu: `Only hooks from managed settings run here`. In that state, any hook defined in a user, project, or local settings file is neither executed nor shown. The message means that your organization has set `allowManagedHooksOnly`.